**Q: I assumed Tasks was part of the core MCP protocol. A colleague says it isn't. Who's right?**

Your colleague is right as of the Model Context Protocol (MCP) roadmap updated 2026-11-16. Tasks, one of MCP's concepts for asynchronous work that a server hasn't finished yet, is an extension, covered by the Specification Enhancement Proposal SEP-2663. The roadmap expects continued work on Tasks toward eventual inclusion of the extension in the core protocol. That expectation sits in the Agentic Messaging Primitives priority area, beyond the two deliverables prioritized for the period, which are server-initiated events and a composition review. The roadmap is current thinking and does not firmly commit to the move into core.